**Besides type and prefix, what does each cloud secret manager need on self-hosted Claude Managed Agents?**

One extra setting each, required for that store and applicable only to it. Which one depends on `secret_store.type`, the setting that selects the secret manager holding vault credentials:

- `aws_secrets_manager` needs `secret_store.region` (`CMA_SECRET_STORE__REGION`), the AWS Region holding the secrets.
- `gcp_secret_manager` needs `secret_store.project` (`CMA_SECRET_STORE__PROJECT`), the ID of the Google Cloud project holding them.
- `azure_key_vault` needs `secret_store.vault_url` (`CMA_SECRET_STORE__VAULT_URL`), the key vault's URL.

None of the three has a default. An Azure block in the server's YAML settings file looks like this:

```yaml
secret_store:
  type: azure_key_vault
  prefix: cma-
  vault_url: https://my-vault.vault.azure.net
```